A hospital operations analyst has a line chart of wait times for four clinics, each drawn in a different hue. A department head who is colorblind says two of the lines look identical to him, and he cannot tell which clinic is improving.

The data-visualization skill in Anthropic's Data Analyst plugin, kept in the GitHub repository anthropics/knowledge-work-plugins, has a rule for this case. It tells Claude: "Never rely on color alone to distinguish data series." A series is one group of plotted values, such as a single clinic's line. For colorblind readers, the skill offers three additions: pattern fills, different line styles (solid, dashed, dotted), or direct labels.

On the analyst's chart, that means varying the line style between clinics, or writing each clinic's name on its line. A bar version could use pattern fills. The colors can stay, as long as something else also separates the series.